`on-work.sh` is the host script in the NVIDIA OpenShell self-hosted sandbox demo for Claude Managed Agents, found in `managed-agents/self-hosted-sandboxes/openshell` of anthropics/claude-quickstarts. The poller, `ant beta:worker poll`, runs it once for each work item it claims. When the script exits non-zero, the poller stops that work item and nothing retries it. Such an exit can come from having no OpenShell gateway (the local service that creates sandboxes), from an image the gateway cannot find, or from a policy that OpenShell rejects.